One cleanup step applies to integrations upgrading from Claude Opus 4.7 or Claude Opus 4.6: look through the Messages API requests for any beta header that was added to reach 1M tokens of context, and delete it. The header has no job left on Claude Opus 5.6, which provides its full 1M token context window without one.